**Worked example: reading a catalog scan from the `seo-ai-visibility` skill**

The catalog refresh in Anthropic's Small Business plugin (skill `seo-ai-visibility`) has Claude score a store's whole catalog before rewriting a single product, so that the owner can see how large the problem is. The skill illustrates the result with this sample report:

```
Catalog scan — 412 products

Missing SEO description        318   77%
Missing or duplicate alt text  287   70%
Description under 40 words     201   49%
Duplicate description text      94   23%  (11 clusters)
Title is a bare SKU             38    9%

Fully complete                  41   10%

Worst 25 by revenue: 19 have no SEO fields and 22 have no alt text. Those
are the ones losing money, so they go first.
```

The rows trace back to what gets scored. Four fields receive a pass or fail with a reason: title, description, image alt text, and SEO title and description. The row with 11 clusters comes from a fifth check, for duplicate descriptions, which exists because stores routinely reuse one paragraph on many products.

The two largest rows concern SEO text and alt text. To pass, the SEO title and description must be present, unique, within the length limits and different from the product title. Alt text passes only if every image has it and it describes the image, so a copied-in product title fails.

The closing lines set the work order, which follows revenue and not score. Claude is to sort products by units sold or revenue over the last 90 days, begin at the top, and tell the owner that it is ordering the work this way. A product that sells one unit a year may score badly, but fixing it would waste the owner's approval attention.